**I learned that compacting history or introducing a new tool definition always means editing the conversation and breaking preserved thinking. Has anything changed on the Claude API?**

Yes, where two newer betas are available. Preserved thinking checks that the conversation before a replayed `thinking` block is unchanged, so the safe way to make a change is an append-only form, one that adds to the history without rewriting it. Some history changes have no such form without these betas. On-demand compaction, beta `compact-2026-09-04`, has a form in which thinking in the kept turns stays valid. Beta `inline-tools-2026-09-15` lets you define a tool inside a message. Platform coverage differs between the two, and for compaction the models differ by platform as well, so check availability for your deployment first.